Daniel runs a travel-planning assistant whose conversations grow long in two ways: bulky search results, and pages of back-and-forth with the traveler. He wants a cheap fix that stops the window from filling.

For the search results, tool-result clearing in the Claude API is the match: the `clear_tool_uses_20250919` edit, enabled with the beta `context-management-2025-06-27`. It replaces old tool results with placeholders and has no inference cost. A bounded window avoids the hard context-limit cutoff and also context rot, the decline in recall as tokens pile up.

It has two limits. Clearing does nothing for content that isn't a tool result, such as user messages or the agent's own reasoning; compaction, which summarizes the conversation, suits that. It also carries nothing into the next session, which is the job of the memory tool.